An attack path that a patch reviewer describes only in the body of its reply never gets to the user of the Claude Security plugin for Claude Code, because just the final numbered lines and the `PATHS:` line are passed on. For that reason every concrete path the reply mentions must also be listed at the end, even one labelled `set_aside` because it predates the change and is unrelated to the finding. The plugin's patch review brief, `patch-review-brief.md`, sets this requirement.